Recovering from completely unparseable tool-input JSON takes three steps when streaming with the Claude TypeScript SDK's beta tool runner, because such input makes the `for await` iteration reject. First, catch the rejection. Second, rethrow it if it is an `Anthropic.APIError` or if too many turns in a row have failed. Otherwise, send the turn again. A consumed runner cannot be iterated twice, so the new attempt uses a new runner created from `runner.params`.

```typescript
// catch block around the for await loop; attempt counts consecutive failures
if (err instanceof Anthropic.APIError || attempt >= 2) {
  throw err;
}
runner = client.beta.messages.toolRunner({ ...runner.params });
```